**Proving a Claude Code mod's toast arrives on time and only once**

For a Claude Code mod whose `/countdown 3` command should toast `Time is up` after three seconds, a test has two things to show: silence at two seconds, and exactly one toast at three. Record each toast's `e.text` in an array through a `ui.toast` stub, run the command with `$.command.run`, then step time in two moves and check the array after each. The stepping is done by `clock.advance` on the clock from `mock.clock(on)` in `claude-code/testing`.

```typescript
const clock = mock.clock(on)
const toasts: string[] = []
on('ui.toast', ($, e) => { toasts.push(e.text); return { value: undefined } })

await $.command.run({ command: 'countdown', args: '3' })
await clock.advance(2000)
expect(toasts).toEqual([])
await clock.advance(1000)
expect(toasts).toEqual(['Time is up'])
```